**The Validate button for plugin marketplace entries**

**Validate** is a button inside a plugin marketplace entry in the in-app configuration window of Claude Desktop on 3P, available in version 20.3155.0 or later. It checks the marketplace itself by fetching it, and it installs nothing. The result covers three things: the reason a marketplace can't load, the plugins that Claude Desktop would leave out, and the plugin levels (per-plugin settings such as `"required"`) that have no effect.